Ponemon Institute's 2026 Cost of Insider Risks report found that organizations took an average of 67 days to contain an insider incident, even after years of investment in dedicated insider risk programs. Anthropic Deputy CISO Jason Clinton cites the report in his CISO guide to agentic AI to show that response time is the operational difference between insiders and misaligned agents. At agent execution speeds, he argues, responses measured in days are too long.